**Q: First project on the Claude API here. Testers think my recipe app has frozen because the screen stays blank after they tap Send. What can I show them?**

You have a few choices for the silence before the first visible output. Stream the response so text appears as it is written. Use the thinking display. Show a status line such as "Looking through your ingredients", or, in a voice product, play a spoken holding phrase.

Set expectations correctly: these change how long the wait feels more than how long it is, so total time per task may barely move. Note also that a display setting can delay the first text, so time when the first words appear after you change one.